How far does an automated security review look? A developer of a fleet-fuel reporting agent asks this because her hand-made checklist covers only the agent's own configuration, while the agent also runs on a timer and depends on shared resources. On Claude Managed Agents (beta), the `/claude-api managed-agents-secure` subcommand, part of the `claude-api` skill bundled with Claude Code, reaches beyond the config.

It starts by fetching the guide "Secure your Managed Agents deployment". It then reads the agent, the agent's recent sessions, its scheduled deployments, and the environments and vaults that those use. Only recent sessions are included, and the final report states what the skill did not read. Nothing is modified along the way. She needs a current Claude Code (`claude update`) and the `ant` CLI set up for the agent's workspace, since the skill reads through that CLI.